A researcher who has about 3 hours and wants structured training in working fluently with AI can find it on Claude Academy. The program that fits this need runs to 40 lessons and concentrates on bringing an AI-fluent approach to scientific work. Learners should not expect a credential at the end, because no completion badge is awarded. The course, still in beta, is called AI Fluency for Scientists.